Priya is building a Model Context Protocol (MCP) server whose tools read a user's calendar from an outside service. Her prototype uses her own calendar token for everyone, and she now needs each person to grant access to their own account.

The MCP specification (version 2026-07-28) covers this with external, or third-party, authorization through URL mode elicitation. Elicitation lets a server ask the user for something through the client, and URL mode sends the user to a web address instead of showing a form.

Her server starts with two steps. First, acting as an OAuth client to the calendar service, it generates an authorization URL. Second, it stores internal state that binds this elicitation request to the user's identity. The URL mode request goes to the client after that. This flow is separate from MCP authorization, and the server MUST NOT use it to authorize users for itself.